**Q: I'm reviewing a workbook built with the dcf-model skill. My understanding is that the tax rate on the WACC sheet isn't typed in there and comes over from the DCF sheet. Is that right?**

Yes. In the WACC (weighted average cost of capital) sheet template of the dcf-model skill, from Anthropic's financial-services repository, three items link to the DCF sheet: the tax rate, the current stock price and shares outstanding.

The template labels other cells by color. Hardcoded values are yellow inputs, among them the risk-free rate, beta, equity risk premium, credit rating, pre-tax cost of debt, total debt, and cash and equivalents. Cost of equity and after-tax cost of debt are marked as calculated blue cells. The final WACC figure is a green output.